**Q: Has the FTC ever gone after a company for sharing data for training without telling anyone? I'm wondering whether Anthropic's legal plugin tracks a case like that.**

One such case appears in the Product Legal Currency Watch, the reference file of fast-changing law in the product-legal plugin of Anthropic's claude-for-legal repository. It lists FTC v. Humor Rainbow/OkCupid, dated March 2026, and summarizes it as treating undisclosed training-data sharing as a §5 violation. The case sits under the heading "FTC §5 and dark patterns". The file was last verified on 2026-05-10, and it directs launch reviews that cite an enforcement posture to note that the area moves and should be verified.